Setting up a fresh workstation, a bioinformatics analyst wants one command that will check the quality of a single-cell RNA-seq file, and he needs to know what to install first. The single-cell-rna-qc skill in Anthropic's Bio-Research plugin provides a complete quality control pipeline as the script `scripts/qc_analysis.py`. It requires six packages: anndata, scanpy, scipy, matplotlib, seaborn and numpy. Once those are in place, he passes the input file as an argument:

```bash
python3 scripts/qc_analysis.py input.h5ad
# or for 10X Genomics .h5 files:
python3 scripts/qc_analysis.py raw_feature_bc_matrix.h5
```

The first line runs on an `.h5ad` file, the AnnData format from scanpy/Python workflows. The second runs on an `.h5` file from 10X Genomics Cell Ranger. He does not have to state the format, because the script detects it automatically and loads the file appropriately.